Different questions about Claude API speed call for different metrics. "How long after sending the prompt does the first token get generated?" matters especially in a user-facing application that streams output as it is produced, and the answer is time to first token, or TTFT. "Roughly how quick is this model?" asks for a general indicator: the time spent processing the prompt and producing the response, with input and output tokens per second left out of consideration. That indicator is baseline latency.